**Porting a webhook script from the SDK to plain HTTP**

A script that managed organization webhook endpoints (Claude API, beta) through the Python SDK's `client.beta.organization.webhooks` methods, or through the CLI, never had to name the beta, because those tools send the header automatically. Requests you build yourself must include it each time, whether they list, create, get, update, or delete an endpoint or replace its secret:

```
anthropic-beta: webhooks-2026-10-07
```